**Is there one list of everything on Claude Academy? I keep landing on individual courses from links coworkers send me.**

Yes. The "All resources" page at academy.claude.com/all lists every use case, tutorial and course in Claude Academy in one place, 331 resources in total. Courses are only one of those three kinds of resource, so the 331 figure also counts use cases and tutorials. Course entries show a short description, the number of lessons, the number of quizzes where there are any, and the length. "Claude 101", for example, appears with 13 lessons, 1 quiz and 2.5 hours, which lets you compare options before starting one.